**A new name on your phone appears in your terminal too**

You rename a session in the Claude app or on claude.ai, then later run `claude --resume` on your computer and see the new name there. You might also notice that a session you never named took on a title describing your prompt after you sent it. Both behaviors come from Claude Code's title handling for Remote Control sessions, which run on your machine and are reachable from other devices. The prompt-based retitling applies only to sessions without an explicit name.